**Q: My understanding is that the suggested Claude Tag reporting prompt keeps a human in the loop before anything is sent. Correct?**

Correct. The reporting and handoffs starter instruction in Anthropic's Claude Tag guide for startups, written for a Slack channel, includes these lines:

```
Post the draft in its own thread for [owner] to edit. Nothing goes out until a person approves it.
```

It also has Claude draft each recurring report from the team's threads, docs and data, with sources linked. Reports lead with what changed and what needs a decision, separate what Claude verified from what it assumed, and flag anything missing instead of filling the gap. If a report keeps getting the same edits, Claude should suggest updating the instructions.